**`after_id` and `before_id` (List API Keys, Claude API)**

`after_id` and `before_id` are the optional cursor parameters of List API Keys, `GET /v1/organizations/api_keys`, in the Claude API. A cursor is the ID of an object that marks a position in the list. With `after_id`, the endpoint returns the page of results immediately after that object; with `before_id`, it returns the page immediately before it. Both take strings.

```bash
curl "https://api.anthropic.com/v1/organizations/api_keys?after_id=apikey_01BcDeFgHjKmNpQrStUvWxYz" \
    -H 'anthropic-version: 2026-10-21' \
    -H "Authorization: Bearer $ANTHROPIC_API_KEY"
```